**Answering a procurement form about Claude on cloud platforms**

A buyer comparing cloud routes to Claude often fills in the same rows for each. These model answers cover three platforms where Anthropic is the data processor. Legacy zero data retention (Legacy ZDR) means that prompts and responses are not stored at rest after the API response returns, except where needed to comply with law or combat misuse. HIPAA readiness is the arrangement for protected health information.

**Row 1: Claude Platform on AWS.** "Retention policy matches the first-party Claude API. ZDR can be requested from our Anthropic account representative. HIPAA readiness reaches those eligible features that Claude Platform on AWS supports."

**Row 2: Claude Models on Google Cloud (Anthropic managed).** "Same retention policy as the first-party Claude API, with ZDR on request. HIPAA readiness is limited to the eligible features this platform supports." Keep the words "Anthropic managed" in the answer, because on the Google managed offering the cloud provider is the data processor.

**Row 3: Claude in Microsoft Foundry.** "Legacy ZDR is offered to eligible customers only. It must be requested, and Anthropic has to approve it. Foundry counts as an eligible service for HIPAA readiness once we meet the HIPAA readiness requirements for Microsoft Foundry."

**Row 4: How were these answers verified?** For ZDR eligibility of products and features, the most up-to-date information comes from the contract terms or the Anthropic account representative. For HIPAA, cite the full HIPAA Implementation Guide, which covers Claude Enterprise and configuration requirements and is published in the Anthropic Trust Center at https://trust.anthropic.com/resources.